Before stepping away from his desk, a freelance developer wants to launch a long security review of a client's web app without coming back to find it waiting on a question. The attack surface analysis in the Claude Security plugin for Claude Code can take one to two and a half hours and uses many tokens. For that reason it asks the user to confirm before it starts anything.

He can answer in advance by accepting the cost in the request itself:

```
run an attack surface analysis; I understand it takes long and uses a lot of tokens
```

A request worded this way acknowledges both the time and the token use, so it serves as the confirmation. A request without that acceptance leads to the confirmation question first.